Despite its name, `usage.input_tokens` on the Claude API does not give the total prompt size when prompt caching is in use. It counts just the tokens processed at full price, without the cache. In a healthy cached loop, that is the tail following the last `cache_control` breakpoint, the marker that ends a cached prefix. So an agent that has worked for hours and reports about 4K `input_tokens` did not send a tiny prompt; the remainder was served from cache.